**Telling toolset tools from MCP tools in a session trace**

When reading the trace of a Claude Managed Agents session, the span prefix shows where a tool came from. A call to an MCP tool is named `anthropic.mcp_tool_use <name>`, and its `anthropic.mcp.server.name` attribute identifies the server. A prebuilt-toolset tool, such as bash from `agent_toolset_20260401`, that the API ran inside the session's environment container is named `anthropic.tool_use <name>`. The Claude API emits both kinds and sends them to your registered telemetry destination. Because this OpenTelemetry support is beta, the names can change between versions.